Who receives a trademark triage next is determined by the practice profile at `~/.claude/plugins/config/claude-for-legal/ip-legal/CLAUDE.md`: either the trademark outside counsel or the in-house IP counsel it names. Routing to that person is one of the items under Recommended next steps in the memo produced by `/ip-legal:clearance`, the first-pass clearance skill of the IP Counsel plugin in Anthropic's claude-for-legal GitHub repository.